**Questions and answers about Featurebase for Claude**

*What kind of item is Featurebase in the Claude marketplace?*
It is a plugin, and its stated job is to connect Claude to Featurebase.

*How many components come with the plugin?*
There is one. The "What's included" part of the Featurebase listing contains a single entry, and that entry is labeled as a connector.

*What is the connector called, and where does it point?*
The connector shares the plugin's name, Featurebase. Its destination is given as `mcp.featurebase.app`.

*A team handles tickets and also maintains a help center. Does the listing mention that work?*
Yes. Tickets and help center workflows are both among the uses that the Featurebase listing names. The other three are customer support, feedback and CRM (customer relationship management).

*Does each of those five areas have a separate connector?*
No. The plugin's description covers all five areas, while its contents list only the Featurebase connector that reaches `mcp.featurebase.app`.

*Where is the plugin's page, and what action does it offer?*
The page is at claude.com/marketplace/plugins/featurebase, and it offers an "Add to Claude" link that opens in a new tab.